**`isDxtEnabled` and `isDxtSignatureRequired` removed (Claude Desktop)**

`isDxtEnabled` and `isDxtSignatureRequired` became unrecognized keys in Claude Desktop v2.37337.1 (2026-10-13): their settings no longer applied, and the deprecation notice no longer appeared. The replacements are `isDesktopExtensionEnabled` and `isDesktopExtensionSignatureRequired`. Until `isDesktopExtensionEnabled` was set, extensions were off on third-party deployments and allowed on standard deployments. Until `isDesktopExtensionSignatureRequired` was set, unsigned extensions loaded.